A product manager has the container running, with logs scrolling in the terminal, but he doesn't know where to look to chat with the agent and watch it work. Later he would like the desktop alone on the meeting room screen.

The Anthropic Computer Use Demo, from the anthropics/claude-quickstarts repository, serves its combined interface at http://localhost:8080. That page holds both the agent chat and the desktop view, so he opens it first. Three alternative access points exist:

- http://localhost:8501 shows the Streamlit interface only. Streamlit is what the demo's app for interacting with the agent loop is built with.
- http://localhost:6080/vnc.html shows the desktop view only, which suits his meeting.
- `vnc://localhost:5900` is a direct connection for VNC clients.

These four addresses correspond to the ports that the `docker run` command publishes:

```bash
-p 5900:5900 -p 8501:8501 -p 6080:6080 -p 8080:8080
```